# Troubleshooting: Claude Code isn't using the LLM gateway

These entries cover Claude Code sessions that should route through an organization's LLM gateway, the proxy between Claude Code and the model provider. Run `/status`, which opens on the **Status** tab, and match what you see.

**No `Anthropic base URL` line.** The line is displayed only when a gateway address has been set. Without it, Claude Code isn't pointed at the gateway. Set `ANTHROPIC_BASE_URL` to the address from your gateway team.

**`Login method` shows a claude.ai account.** Check the other lines first. An `Auth token` or `API key` line that names `ANTHROPIC_AUTH_TOKEN`, `ANTHROPIC_API_KEY`, or an `apiKeyHelper` confirms an active gateway credential. If no line shows your gateway credential, set it yourself.

**An `Unused API key` line appears.** A key is present in `ANTHROPIC_API_KEY`, but this session isn't using it. When that key is your gateway key, open `/config` and turn on **Use custom API key**.

**`Gateway sign-in` reads `not signed in`.** You see this line when your organization has developers sign in with a company account. Run `/login`.

**The gateway works in one terminal but not in a new terminal or an editor.** Shell exports cover only the terminal session where you ran them and the programs started from it. An editor opened from the dock or the Start menu never sees them. For new terminals, copy the same export lines into your shell profile, for example `~/.zshrc`, `~/.bashrc`, or the PowerShell `$PROFILE`.